**A tool call as the last verification step**

A tool call is the test that follows the log check when you verify an MCP tunnel behind a forward proxy in Claude Enterprise. The log check comes first: the tunnel client's `relay authenticated` lines must list your route names, no `at capacity` line may appear, and on Helm each pod must show `2/2` under `READY`. Output that differs calls for troubleshooting the connection. After that, on both Helm and Docker Compose, the tunnel is tested with a tool call.